"What will it touch, and how long does one pass take?" asks a QA lead at a tool-rental chain, whose test conversations and grader must stay comparable with last quarter's.

The Claude API skill's `hillclimb` command asks four questions and shows a plan before she approves any spending. Anthropic's first search on the tau2-bench retail benchmark (September 6, 2026) shows what that looks like. Its plan left five things unchanged: the user simulator, the grader, caching, temperature and the tasks. Only effort, model and prompt varied. The fourth question began by sizing a pass:

```text
One pass over the full set is 114 cases x 1 rep on claude-opus-5, roughly 22 minutes.
```

Those figures belong to that benchmark on Claude Opus 5, so she should read her own plan for what is held fixed before approving it.